A client calls a research salesperson to ask where a quoted executive remark came from, and the note gives no clue. Under the citation checks of the earnings-analysis skill in Anthropic's anthropics/financial-services repository, which are marked mandatory, earnings call quotes must cite the specific speaker and an approximate timestamp. The other attribution rules are equally specific. Every figure has a specific source with document and date. Every table has a specific source with a document reference. The beat/miss analysis, which compares results with expectations, cites its consensus source with a date. Guidance changes cite both the current and the prior guidance sources. Key statistics have footnotes with specific page or slide references. These checks belong to the Step 15 checklist and are verified before publishing, so a note that passed them would have let the salesperson trace the quote.